The Code w/ Claude 2026 session "Tool, skill, or subagent? Decomposing an agent that outgrew its prompt" teaches its decision framework by having participants do the work, according to the session's description. That framework concerns whether logic belongs in a tool, a skill, or a subagent. Participants inherit an inventory agent that is 402 lines long and decompose it live on Claude Managed Agents. After every change they run evals (evaluations) to see what flips.